**We hold a refresh token from when a customer signed in with Claude on our site. Could their connecting our connector break it?**

It could, if the sign-in request that your authorization server sends to `auth.claude.com` during connector sign-up includes `offline_access` in `scope`. A new sign-in with that scope can end the refresh token that your product has for the person.

For that reason, leave `offline_access` out of `scope` in the connector flow. When your product needs a refresh token for someone, request `offline_access` at the time they sign in from your product itself. Signing in with Claude is a Beta Service, so these details can change during the beta.